**Q: My customer matched Anthropic's eligibility list, so they have EFS now? I figured the list was the approval.**

Being on the list doesn't give approval for Enterprise Frontier Safeguards (EFS). It makes a customer with a direct agreement eligible, and you still have work to do on Claude Platform. Create a single user profile for that customer and mark it as eligible, then wait for Anthropic to decide. Save the user profile ID with your own customer record.

One profile per customer is the rule, with one exception: if the customer serves Claude to customers of their own, use two user profiles instead of one.